The List organization users endpoint of the Claude Compliance API can be called with curl as shown here. `$ORG_UUID` holds the organization UUID, the `anthropic-version` header is set to `2026-10-21`, and the compliance API key in `$ANTHROPIC_COMPLIANCE_API_KEY` is sent as a Bearer token in the `Authorization` header.

```bash
curl https://api.anthropic.com/v1/compliance/organizations/$ORG_UUID/users \
    -H 'anthropic-version: 2026-10-21' \
    -H "Authorization: Bearer $ANTHROPIC_COMPLIANCE_API_KEY"
```